What an agent sees on screen may contain instructions that its developer never wrote, whether in a site it visits or inside a picture. This is prompt injection, and together with jailbreaks it can affect any frontier AI system. Claude is no exception when a model such as Claude Sonnet 5 or Claude Opus 5.5 operates a desktop, which is why the security precautions for the computer use tool need to be in place.